Before any new slide is added to a presentation built from a company template, the slides already in that template should be removed. In python-pptx, with `prs` as the opened presentation, a loop drops them one at a time until none remain:

```python
while len(prs.slides) > 0:
    rId = prs.slides._sldIdLst[0].rId
    prs.part.drop_rel(rId)
    del prs.slides._sldIdLst[0]
```

Doing this every time is the fourth rule for generated skills, named "Delete slides first", in the ppt-template-creator skill of Anthropic's anthropics/financial-services repository.